Claude's prompt cache is per-model, so cache health observed on one model does not establish it for another. In an eval-driven cost-reduction search, which compares configurations to find lower cost at equal-or-better quality, this scoping sets a rule: the caching health check runs again after every model decision, just as it does after every effort decision. The check confirms that breakpoints are set, the cached prefix has no dynamic content, and `cache_read_input_tokens` is nonzero.